**Users report some items don't come up in search since we moved Claude Enterprise to our own key. Which content should I expect to be affected?**

Check when each item was added. With a customer-managed encryption key (CMEK), two groups might be missing from search:

- Content added on the day the key was added.
- Content added between key setup and December 10, 2026, which applies only if the key was added before that date.

In both cases the gap lasts until the content is next updated. If a missing item is a Cowork session in the cloud, the cause is different: those sessions aren't indexed, so search matches only their titles.